A developer at a consulting firm knows the company has several hundred active Claude projects, yet his export always holds exactly 100 rows.

He is reading only the first page of Get Project Usage, the beta Claude API endpoint `GET /v1/organizations/analytics/projects` (Claude Enterprise plan, `read:analytics` key scope, new projects experience). The `limit` parameter sets the results per page; it defaults to 100 and accepts 1 to 1000. Each response has a `next_page` field, an opaque cursor that he passes back unchanged as `page`.

```bash
curl -G https://api.anthropic.com/v1/organizations/analytics/projects \
    -d 'date=2026-03-10' \
    -d 'limit=1000' \
    --data-urlencode "page=$NEXT_PAGE" \
    -H 'anthropic-version: 2026-10-21' \
    -H "Authorization: Bearer $ANTHROPIC_API_KEY"
```

His first request omits `page`. He repeats the call with each new cursor until `next_page` is null, which means there are no more results.